Each iteration of the TypeScript SDK's beta tool runner shows you Claude's message before any tool executes, which gives you a chance to refuse. Refusing means answering all of the message's calls yourself, each with its own `tool_result`, and sending those together with the assistant turn. Leave out the results and execution goes ahead. The method for this on the Claude API runner is `pushMessages`; keep a limit on the number of turns when you use it.

```typescript
runner.pushMessages({ role: "assistant", content: message.content }, { role: "user", content: toolResults });
```